**Q: I'm fairly new to this and see several Claude tool names ending in `20250124`. Were those released together, and did all of them need a beta opt-in?**

Three updated tool versions came out together on February 24, 2025, even though their names carry the suffix `20250124`. Only one of them needed a beta header, the request header that opts you into a beta feature:

- `bash_20250124`: no beta header required.
- `text_editor_20250124`: no beta header required.
- `computer_20250124`: required the `computer-use-2025-01-24` beta header.

At that release, an integration using only the bash tool and the text editor tool could skip the header entirely. It became necessary once the computer use tool was part of the request.